**Setting the environment key on the client isn't the only place**

*I assumed that once `AsyncAnthropic` holds my environment key, the poller and handler calls need nothing more. Python, Claude Managed Agents, self-hosted worker woken by webhook. Where do the key and environment ID belong?*

The webhook-driven pattern passes the value of `ANTHROPIC_ENVIRONMENT_KEY` three times: as `auth_token` on the client, and as `environment_key=` on both `work.poller(...)` and `handle_item(...)`. The value of `ANTHROPIC_ENVIRONMENT_ID` goes to those same two calls as `environment_id=`.

```python
environment_key = os.environ["ANTHROPIC_ENVIRONMENT_KEY"]
environment_id = os.environ["ANTHROPIC_ENVIRONMENT_ID"]
client = anthropic.AsyncAnthropic(auth_token=environment_key)

async def drain() -> None:
    async for work in client.beta.environments.work.poller(
        environment_id=environment_id,
        environment_key=environment_key,
        block_ms=None,
        reclaim_older_than_ms=2000,
        drain=True,
        auto_stop=False,
    ):
        await client.beta.environments.work.worker(workdir="/workspace").handle_item(
            work_id=work.id,
            environment_id=environment_id,
            session_id=work.data.id,
            environment_key=environment_key,
            work_secret=work.secret,
        )
```

The environment key is generated in the Console, on the environment's page.